A travel-planning app shows a small activity line whenever its assistant reaches out to a booking system, and the developer needs to know which tool ran and with what arguments. If that system is attached through the MCP connector (beta), which links the Messages API to remote Model Context Protocol servers without a separate client, the response records each call as an `mcp_tool_use` content block:

```json
{
  "type": "mcp_tool_use",
  "id": "mcptoolu_014Q35RayjACSWkSj4X2yov1",
  "name": "echo",
  "server_name": "example-mcp",
  "input": { "param1": "value1", "param2": "value2" }
}
```

Five fields are present. `type` marks the kind of block and `id` identifies this particular call. `name` is the tool that Claude called, `server_name` says which MCP server offers it, and `input` is an object holding the arguments. The activity line can be built from `server_name`, `name` and `input`.